The `max-tokens-3-5-sonnet-2024-07-15` header ceased to be a requirement on August 19, 2024. On that date, 8,192-token outputs on Claude Sonnet 3.5 came out of beta in the Claude API. The header had been introduced on July 15, 2024, in this form:

```
anthropic-beta: max-tokens-3-5-sonnet-2024-07-15
```

After the August change, Claude Sonnet 3.5 could produce outputs of that length without it.